Browser use tool and computer use tool calls take away the usual freedom over execution order in the Claude API. When Claude returns several member tool calls of either tool in one turn, called a batch action, the application runs them sequentially, in the order they appear, and stops at the first failure. The calls that are skipped after that failure are answered with wording that is not the developer's own: each of the two tools defines the exact text to return.